**Consent and token exchange in a Zoom integration: which URL to call**

A Zoom integration that uses OAuth with user consent has two steps to direct to the right address: getting that consent and exchanging for a token. For consent, the URL is `https://zoom.us/oauth/authorize`. When the app moves on to token exchange, it calls `https://zoom.us/oauth/token` instead. This pairing is the guidance of the partner-built Zoom plugin for Claude, stated under the heading "High-Frequency Endpoint Mistake" in its OAuth `common-errors.md` page, which is part of the `anthropics/knowledge-work-plugins` repository on GitHub.